**What's the command to switch off Google's retention and sharing for a Claude model?**

*We're preparing existing projects for EFS. Is it one call per project?*

It's one call per project, model, and endpoint where either setting is on. For Enterprise Frontier Safeguards (EFS, in beta) on Google Cloud, this request disables both data retention and data sharing for a single Claude model:

```bash
curl "https://HOST/v1beta1/projects/PROJECT_ID/locations/LOCATION/publishers/anthropic/models/MODEL:setPublisherModelConfig" \
  -H "Authorization: Bearer $(gcloud auth print-access-token)" \
  -H "content-type: application/json" \
  -d '{
    "publisherModelConfig": {
      "claudeFeatureConfig": {"advancedAiEnabled": false},
      "dataSharingEnabledProvider": "MODEL_PROVIDER_UNSPECIFIED"
    },
    "updateMask": "claudeFeatureConfig.advancedAiEnabled,dataSharingEnabledProvider"
  }'
```

Fill in `HOST` and `LOCATION` from the endpoint, for example `aiplatform.us.rep.googleapis.com` with `us`. New projects already have both settings off. If you use the Cyber Verification Program, ask your Anthropic account team before running it.